An IT manager at a design firm is rolling out Claude Desktop to staff who have no reason to run Claude Code on other machines. He wants remote connections gone altogether and has been searching for an on/off switch.

The control is the host allowlist. For users who sign in with a Claude account, an admin turns Claude Desktop's SSH sessions off by setting the `sshHostAllowlist` key in Claude Code's managed settings to an empty array:

```json
{
  "sshHostAllowlist": []
}
```

He has to set `[]` in every managed source. If the firm delivers server-managed settings, that means there as well as on each computer. To confirm, he restarts Desktop and opens the environment selector in the **Code** tab: no saved connection is listed, and **Add SSH connection** is gone. The Claude Code CLI and IDE extensions don't read this key.